**My team has lots of projects in claude.ai chat already. If our Owner switches on the new Projects, do those disappear or get converted?**

They stay. After a Team or Enterprise organization turns on the new Projects (public beta, where Claude coordinates work through threads), members keep their classic projects. Classic projects are the earlier kind in claude.ai chat and Cowork, which group conversations and reference files but have no threads.

Upgrading is a step that a member takes. A member can upgrade a classic project that they created, from that project's own page. Not every classic project qualifies: a shared project or an archived project, for example, can't be upgraded.